The timing of a file rewind in the Claude Agent SDK decides how much an app has to save. A rewind made on the spot, during message processing, needs only the checkpoint UUID passed to `rewindFiles()`. A rewind postponed until the stream has finished needs one more value so the session can be resumed. That additional value is the session ID, available as `message.session_id`.